Should the version number in an agent update be the current one or the next one? For Claude Managed Agents (beta) in the Anthropic Go SDK, the caller supplies the version that the agent already has, written `anthropic.Int(agent.Version)`. A new prompt goes beside it as `anthropic.String(...)`. Both values belong in `anthropic.BetaAgentUpdateParams`, under `Version` and `System`, while the agent ID stands on its own right after `ctx` in `client.Beta.Agents.Update`.

```go
params := anthropic.BetaAgentUpdateParams{
    Version: anthropic.Int(agent.Version),
    System:  anthropic.String("You explain Go code to new teammates."),
}
updatedAgent, err := client.Beta.Agents.Update(ctx, agent.ID, params)
```